Oskar is adding conversation summarizing to a coding assistant. He looks for a threshold that decides when the summary kicks in and a switch that stops generation afterward, and he finds neither.

Neither exists for `BetaCompactionConfig` in the Claude beta Messages API, the setting that compacts a whole conversation into a signed `compaction` block. Its definition says: "There is no trigger and no pause flag: sending the parameter compacts, and nothing is sampled after the block."

Two consequences follow for Oskar's code. Because including the parameter is what causes compaction, his application picks the moment by adding it only to the request that should compact. And because nothing is sampled after the `compaction` block, that response holds the block alone. The conversation resumes in a later request that sends the block back first in `messages`.